**`client.skills.list` as a pre-upload conflict check**

`client.skills.list(source="custom")` can serve as a check before uploading custom skills with the Anthropic Python SDK. Skills cannot have duplicate display titles, so the Claude Cookbook custom Skills tutorial (published October 15, 2025) lists the existing custom skills and compares each `display_name` with the titles it is about to create. Matches are collected for optional deletion, which also deletes their versions.

```python
skill_titles_to_create = [
    "Financial Ratio Analyzer",
    "Corporate Brand Guidelines",
    "Financial Modeling Suite",
]

conflicting_skills = []
for skill in client.skills.list(source="custom").data:
    if skill.display_name in skill_titles_to_create:
        conflicting_skills.append(skill)
```